**Running two Sonnet versions doesn't double capacity**

Match days push a sports-commentary service close to its ceiling on Claude Sonnet 5.5. Its architect has an idea: split requests between Claude Sonnet 5.5 and Claude Sonnet 5.6 for twice the room, and switch half of the load over at kickoff.

Both parts of the plan run into how limits work on the Claude API. Claude Sonnet 5.6 shares its rate limits with Claude Sonnet 5.5, so traffic to either model draws on the same allowance. Any custom limits that the service has are shared in the same way, which means that they already cover the new model.

The ramp limit is the exception, because Claude Sonnet 5.6 has its own. Heavy traffic should therefore move to it gradually. The architect should shift the load in steps ahead of the match, not in a single jump.